`user.email` and `user.account_uuid` name the signed-in member on each turn's spans and log records when Claude for M365 add-ins (Excel, PowerPoint, Word, Outlook) report to an OpenTelemetry collector delivered by an administrator-managed settings document. With a Claude for Government sign-in, `organization.id` names the organization as well. One exception applies: a model call Claude makes while running a tool is reported with the model and token counts only.